**My nightly agent on Claude Managed Agents labels new helpdesk tickets. No human triggers it, so whose login should it use for our OAuth-protected MCP server?**

Nobody's. An agent that isn't working for any one user is the case workload authorization grants (WAG) were made for. With WAG, a beta feature of Claude Managed Agents that is available by request, the agent reaches the MCP server under its own identity, so you don't need to lend it a person's account.

The deciding question is whether the agent acts for a specific user. A ticket-triage agent handles everything that comes in, so WAG fits. An agent that reads one person's email acts for that person, so you store that user's token in a vault instead of using WAG.